Margins are thin at a startup that writes product-review digests, so its developer stays on legacy Claude Sonnet 4.6, reasoning that older means cheaper. Claude Platform's base prices per million tokens say otherwise:

| Model | Input | Output |
| :---- | :---- | :---- |
| Claude Fable 5.2 | $8 | $40 |
| Claude Opus 5.6 | $4 | $20 |
| Claude Sonnet 4.6 (legacy) | $3 | $15 |
| Claude Sonnet 5.6 | $2 | $10 |
| Claude Haiku 5.5 | From $0.10 | From $0.50 |

Claude Sonnet 5.6, the current Sonnet model, charges $1 less per million input tokens and $5 less per million output tokens than Claude Sonnet 4.6. Claude Haiku 5.5 is listed with starting prices rather than flat ones. These are base rates, before the Batch API discount or prompt caching pricing. For the digest startup, the per-token price argues for considering Sonnet 5.6 instead of staying put.